A server author who wants the LLM to understand what a tool is for can supply a short human-readable explanation, such as "Find a resource by ID or name" for `find_resource`. Model Context Protocol (MCP) clients can draw on that text to give the model a better grasp of the tools on offer, much as a "hint" would. In the 2026-07-28 schema the explanation belongs in the `description` field of the `Tool` definition, which is optional.